# Administrator's decision guide: dynamic workflows in Claude Code

Dynamic workflows are scripts that orchestrate many subagents. Users can reach them in the CLI, the Desktop app, the IDE extensions, non-interactive mode with `claude -p`, and the Agent SDK. The disable settings are the same on all of these surfaces.

**You want workflows off for the whole organization.** There are two controls. One is an entry in managed settings:

```json
{
  "disableWorkflows": true
}
```

The other is the toggle on the Claude Code admin settings page at https://claude.ai/admin-settings/claude-code.

**Some sessions go through an LLM gateway.** Check what you rely on. With only the admin settings toggle or server-managed settings in place, workflows can still run when `ANTHROPIC_BASE_URL` points at an LLM gateway.

**You need to tell users what will change.** With workflows disabled, the `/workflows` progress view, the workflow commands and the `/workflow-authoring` skill become unavailable. The `ultracode` keyword stops triggering a run, and the **Ultracode** toggle disappears from `/effort`. Disabling does not halt existing work: a run that was already in progress keeps going.

**You are keeping workflows and use an `availableModels` allowlist.** Workflow agents get their models in the same order as subagents. A model named by the script for a stage is treated as the per-invocation model, and an agent with no other assignment uses the session's model. When the allowlist blocks a model the script asks for, the agent runs on a substitute under the subagent substitution rules.